Potters at a community studio check in with a kiln-firing assistant roughly every half hour during a firing. Each question goes to Claude Opus 5.6 with a long glaze and temperature reference, and the Rust developer wants the stored copy of that reference to last across those gaps.

Prompt caching on the Claude API supports a one-hour TTL (time to live, the lifetime of a cache entry). In the beta Rust SDK, the value is built from `CacheControlEphemeral` and given to `cache_control(...)` in the spot where `CacheControl::ephemeral()` would otherwise go:

```rust
let system = TextBlockParam::new(firing_reference)
    .cache_control(CacheControlEphemeral::new().ttl(CacheControlEphemeralTtl::OneHour));
let message = client.messages().create(params.system([system])).await?;
println!("Read from cache: {:?}", message.usage.cache_read_input_tokens);
```

The last line prints how many input tokens were read from the cache, so a question sent thirty minutes later shows whether the reference was reused.